Picking out one Claude Managed Agents session from several in your workspace comes down to its identifier. Open the Claude Console and copy it there, run `ant beta:sessions list` and read it from the output, or take it from the response to the request that created the session. The value looks like `sesn_011CZkZAtmR3yMPDzynEDxu7`. That session ID is the argument you hand to `ant beta:sessions connect`, which needs version 1.32.0 or later of the `ant` CLI and a session from your workspace.